`GET /v1/organizations/spend_limits` is the List Spend Limits endpoint of the Claude API. A call to it returns the spend limits that belong to the organization. The endpoint is in beta, so every request must carry the value `spend-limit-reads-2026-09-26` in the `anthropic-beta` header. For Claude Console organizations, listing is also in an early access preview.

```bash
curl https://api.anthropic.com/v1/organizations/spend_limits \
    -H 'anthropic-version: 2026-10-21' \
    -H 'anthropic-beta: spend-limit-reads-2026-09-26' \
    -H "Authorization: Bearer $ANTHROPIC_API_KEY"
```